Every morning a developer at a flower wholesaler saves a snapshot of Claude's Slack settings and compares it with yesterday's file. The comparison reveals that something differs, but a value changed twice in one day shows up as a single difference, or none.

The settings belong to Claude Tag, which is Claude answering as a teammate in Slack, and she reads them with the Claude Tag API, a beta for Claude Enterprise organizations. The Activity Feed suits her purpose better than snapshots: it has Claude Tag events, which are recorded when a Claude Tag change is made. She can look at the recorded events instead of inferring changes from two files.

For the present state, auditing through the API remains the right tool, since it shows which settings apply and where each one comes from.